A beekeeping-supplies shop runs a hive-troubleshooting chat on the Claude API. After turning down the setting that governs how hard Claude works, the developer saw average token use fall and wrote a fixed per-answer number into the budget spreadsheet. Then a tangled question about a failing colony used far more than that number.

The setting is the `effort` parameter. It guides how deeply Claude thinks, and a lower level reduces thinking and token usage overall. It makes no promise about how many tokens a particular request will consume.

For a strict bound, the developer needs `max_tokens`, which limits a request's entire output, thinking plus response text. It must leave room for both, and a response that hits it ends with `stop_reason: "max_tokens"`. The shop can use both: `effort` to lower typical usage and `max_tokens` to fix the worst case.